**I returned `trustBootstrapDelivery` from our bootstrap server and nothing changed. Bug?**

That is expected behavior. In Claude Desktop on third-party (3P) deployments, `trustBootstrapDelivery` (which skips the consent prompt for bootstrap-delivered settings) is labeled MDM only, and so are `bootstrapHeaders` (static headers for the bootstrap fetch) and `bootstrapHeadersHelper` (a script that prints those headers). The app ignores all three when they arrive in a bootstrap server's response.

Move the key to an MDM (mobile device management) profile or to the local configuration file, which are the two places that can set it. The Enterprise Admin Console won't help here, as these three keys are not available there.